**Getting a Claude API key for the Agent SDK notebooks**

Running the agent notebooks in the `claude_agent_sdk` directory of Anthropic's claude-cookbooks repository takes a Claude API key. The setup guide for these Claude Agent SDK recipes gives four steps: go to platform.claude.com, create an account or log in to an existing one, choose "Get API keys", and copy the key into the `.env` file. The line that receives it there begins as follows:

```
ANTHROPIC_API_KEY=
```